**Finding out which workspaces a service account has in the Claude API**

When an administrator wants to see the workspaces tied to a particular service account, the Claude API answers that with a GET request on the account's `workspaces` path:

```
GET /v1/organizations/service_accounts/{service_account_id}/workspaces
```

Authentication is by OAuth access token, and the token must have the `org:admin` scope; an Admin API key is not an accepted credential here. This organization endpoint is titled "List Workspaces For Service Account".